Only the wrong values need changing in the editing stage of a Claude Enterprise MCP tunnel correction, and the change stays undeployed for now. The replacements are whatever an Owner finds on the correct tunnel's page. An Argo CD install must already have automated sync switched off. The place to edit depends on the tool. With Helm, the domain is `tunnel.domain` and the ID is `tunnel.id` in the values. With Docker Compose, the first host's `.env` carries them as `TUNNEL_DOMAIN` and `TUNNEL_ID`.